**I'm building request telemetry. Where does the Claude API report thinking it threw away, in both normal and streamed responses?**

Record the `input_transformations` array. It lists thinking blocks that the API dropped, along with invalid ones that it let through, and it is empty when neither occurred. You get it by sending the beta header `anthropic-beta: thinking-binding-controls-2026-08-01` to a model that supports thinking.

Its location depends on how you call. A non-streamed response carries it next to `usage`. A stream puts it inside the `message` object of the `message_start` event. One exception matters for telemetry: after a mid-stream fallback, the array in the final `message_delta` event is the one that counts, so store that in place of the earlier value.